This `tool_choice` value allows no more than one tool call in a Claude API response:

```json
{"type": "auto", "disable_parallel_tool_use": true}
```

It remains valid on models that reject forced tool use, Claude Opus 5.6 and Claude Fable 5.1 among them, because `auto` is unaffected by that restriction. A response may still contain no call at all. The stricter "exactly one call" behavior came from putting `disable_parallel_tool_use` together with type `any` or `tool`, and those types return a 400 on these models.